**Trade-offs of Claude's extended thinking**

Extended thinking, the feature that lets Claude reason through a problem before giving its final response, has one clear benefit and two clear costs. The benefit is better accuracy on complex tasks. The first cost is money: all thinking tokens are paid for, so a request with thinking is more expensive. The second cost is latency, because thinking takes time and the answer arrives later. A developer using Claude on Amazon Bedrock weighs these three effects against each other when deciding whether to use the feature.